**Q: What did Anthropic announce in its October 2025 article on Claude Code and permission prompts?**

Anthropic published "Beyond permission prompts: making Claude Code more secure and autonomous" on October 8, 2025. The article introduced two Claude Code features built on sandboxing, which means setting boundaries within which Claude can work freely. The first was a sandboxed bash tool, which lets Claude run commands within limits that the user defines. The second was Claude Code on the web, which runs Claude Code in an isolated sandbox in the cloud. Anthropic said both features are designed to give developers a more secure place to work, while also letting Claude run more autonomously and with fewer permission prompts.